A console script can show an answer as it forms and finish with one line giving the model and the outcome. This Python SDK loop does so for a Claude API stream using the server-side fallback beta, in which another model may take over a refused request:

```python
model = None
for event in stream:
    match event.type:
        case "message_start":
            model = event.message.model
        case "content_block_start":
            block = event.content_block
            if block.type == "fallback":
                model = block.to.model
        case "content_block_delta":
            delta = event.delta
            if delta.type == "text_delta":
                print(delta.text, end="", flush=True)
        case "message_delta":
            print(f"\n{model} {event.delta.stop_reason}")
```

An outcome of `refusal` calls for discarding the text. Live output comes from `content_block_delta`, and the closing line comes from `message_delta`.